**Where Code Modernization runs the old system**

The Code Modernization plugin takes its baselines from the legacy code running locally or against a test environment that the user named. Production services, third-party services, new accounts and real data are off limits unless the approved plan names them. If a recorded response contains a token, that token is replaced before anything is saved. Every command also stops the servers it started.